In a code review for a crossword-clue generator, one teammate objects: "We're on Google Cloud, so use `AnthropicVertex`, and drop anything Vertex AI doesn't support." The project's requests, though, go to `claude.googleapis.com`.

That host identifies Claude Models on Google Cloud (Anthropic managed), which Anthropic operates. Vertex AI is Google's separate offering, with hosts containing `aiplatform`. Vertex AI's feature limits don't apply to the Anthropic-managed platform, and `AnthropicVertex` is the wrong client for it. The Python code uses this beta client:

```python
from anthropic import AnthropicGoogleCloud

client = AnthropicGoogleCloud()
```

The working rule is to treat the platform as the Claude API unless it documents a difference. Request bodies, streaming, responses and the `anthropic-version` and `anthropic-beta` headers match. Model IDs match too, such as `claude-sonnet-5-6`, with no prefix and no `@` date separator. Documented differences include the URL, Google credentials instead of API keys, and no MCP tunnels.